A district literacy coordinator has been asked to review how an AI tool plans reading and writing lessons before she recommends it to colleagues. She wants to read the actual teaching rules, not just sample output.

For Claude for Teachers, those rules are in the GitHub repository anthropics/k12-teacher-skills, which holds the source code and evaluation framework for the agent skills included with the product. One of the four skills, `k12-lesson-plan-creation`, builds classroom-ready, standards-aligned lesson plans. When the subject is ELA (English language arts), it loads `references/ela.md`, titled "ELA — lesson pedagogy". The full path is:

```
plugin/skills/k12-lesson-plan-creation/references/ela.md
```

In that file she can check what Claude is told to clarify with the teacher, how it grounds a lesson in standards, and how lesson structure changes by grade band.